An administrator who accepts every suggested value in the Claude Console's guided federation setup ends up with a rule whose lifetime setting is 600 seconds and whose scope is `workspace:developer`. Someone who sends an API request and leaves the lifetime out gets 3,600 seconds instead. The smaller figure is an adjustable prefill, `token_lifetime_seconds=600`, which the Connect workload wizard for Workload Identity Federation supplies alongside the equally adjustable `oauth_scope=workspace:developer`.